# Trade-off analysis: keeping a quick lookup route lean on Claude Haiku 5.5

Consider a Messages API route that answers short questions about train times by calling one timetable tool. On Claude Haiku 4.5 it ran with no thinking and a tight `max_tokens`. On Claude Haiku 5.5, adaptive thinking counts toward `max_tokens`, so the same tight limit can be exhausted by thinking, ending the response with `stop_reason: "max_tokens"` before a word of text appears. Three levers bear on the outcome.

**Raise `max_tokens`.** The model keeps thinking as much as before, and the answer now has space after it.

**Lower the effort level.** `output_config.effort` has replaced `budget_tokens` as the control over thinking. At a lower level Claude Haiku 5.5 thinks less, and it can skip thinking on simpler requests. This is the recommended setting for workloads that previously had no thinking or a small, token-saving budget, which describes this route.

**Choose `tool_choice` deliberately.** Setting it to `any` or naming the timetable tool makes the response begin with the call and bypass thinking. The cost is that the model can't reason about an ambiguous question before it calls. To permit that reasoning, send the following and state in the prompt when the tool should be used:

```json
"tool_choice": {"type": "auto"}
```

Under `auto`, the response may include `thinking` blocks, and they must travel back unchanged with the tool results.

For this route, a lower effort level fits its history best, and a higher limit remains available if empty responses persist.